`agents.create`, `agents.update`, `agents.list` and `agents.get` correspond to these agent routes on Claude Models on Google Cloud (Anthropic managed):

| IAM permission | Route |
| --- | --- |
| `agents.create` | `POST /v1/agents` |
| `agents.update` | `POST /v1/agents/{agent_id}` |
| `agents.list` | `GET /v1/agents` |
| `agents.get` | `GET /v1/agents/{agent_id}` |
| `agents.get` | `GET /v1/agents/{agent_id}/versions` |

The predefined Viewer role, `roles/claude.viewer`, is limited to the three GET routes. Both POST routes call for `roles/claude.user` or `roles/claude.admin`.